Letting several tool calls of one session overlap requires a setting change on the `ant` CLI worker for self-hosted Claude Managed Agents (beta), since the limit starts at `1`. Raise it and calls run concurrently, following the rules that the SDK applies. To have no limit at all, use `-1`:

```bash
ant beta:worker run --max-concurrent-calls -1
```

That flag, `--max-concurrent-calls`, has no effect on an `ant beta:worker poll` command that uses `--on-work`. It goes on the `run` command started by the script.